**Q: What cleanup does refused content need before it goes back as an assistant message, and does order matter?**

Two steps are needed, in a fixed order: leave out tool calls that have no result, then trim the trailing whitespace. This applies when a fallback credit retry (Messages API beta `fallback-credit-2026-07-01`) continues a refused Claude response on another model, which is possible when `fallback_has_prefill_claim` is `true`. With the Anthropic Python SDK:

```python
def continuation(content):
    blocks = [block for block in content if block.type != "tool_use"]
    if blocks and blocks[-1].type == "text":
        blocks[-1] = blocks[-1].model_copy(update={"text": blocks[-1].text.rstrip()})
    return {"role": "assistant", "content": blocks}
```

The list comprehension filters out `tool_use` blocks. The trim then runs on whichever block is last after filtering, and only if the list is non-empty and that block is `text`.